**I'm new to the Claude Compliance API and found `org_parent_join_proposal_created` in our activity list. What is it, and what's in it?**

That activity type records that an organization parent join proposal was created. It comes back from `GET /v1/compliance/activities` like any other activity. Besides the usual `type`, `actor`, `id`, `created_at`, `organization_id` and `organization_uuid`, it has two fields of its own: `incoming_organization_uuid` and `incoming_organization_id`. Each is an optional string that can be null, so write your code to cope when either one is absent. Don't confuse these two with `organization_id` and `organization_uuid`, which are separate fields on the same activity.